**Someone pasted a very long prompt into the Office agent in Word, and our collector only shows part of it. Is that a bug? What else does the root span give us on a Bedrock deployment?**

That's expected. The `user.message` attribute on the root `agent.query` span keeps only the first 4000 characters of the prompt. It is one of two user-generated [content] attributes on that span available in every deployment mode; the other is `document.url`, the URL of the open Office document.

The span also includes `session.id` (an opaque session identifier), `agent.selected_model` (the model the user chose for the session), `office.version` (the Office build number) and `office.platform`, whose value is PC, Mac, OfficeOnline, iOS, Android or Universal.